The inbound and outbound network rules for Claude Code's self-hosted Agent Proxy work differently from each other. Inbound is narrow: allow connections to the proxy's listener, or to the TLS terminator in front of it, only from your runners, and block all other clients. Outbound stays open. Your Claude Tag bundles, which allow or block hosts for sessions, decide which hosts sessions reach beyond the Anthropic hosts that are allowed by default.